**Identifying an entry on a telemetry destination's workspace list**

To refer to one entry on a Claude API telemetry destination's workspace list, use the destination's ID and the workspace's ID as a pair. Code that stores these entries and looks for a single `id` value will not find one, because the entry does not have that field. The pair is `telemetry_destination_id` (`tdst_...`) plus `workspace_id` (`wrkspc_...`), and the object that is identified this way is `TelemetryDestinationWorkspace`.